**Shift+Enter sends my prompt when I use Claude Code in Cursor's terminal. I'd love for it to just add a line. I usually work inside tmux, if that matters.**

Run `/terminal-setup` once in Claude Code. The command writes a Shift+Enter keybinding into the terminal's configuration file, and it is the fix for VS Code, Cursor, Devin Desktop, Alacritty before 0.16, and Zed.

```
/terminal-setup
```

Your tmux habit does matter. Run the command directly in the host terminal, outside tmux or screen, because it needs to write to the host terminal's configuration. When you go back to running Claude Code inside tmux, Shift+Enter also requires tmux configuration.